**Click-to-call from a list of leads with Zoom Phone: how?**

The Zoom Phone skill in the partner-built Zoom plugin for Claude (in Anthropic's knowledge-work-plugins repository) covers this as "Click-to-Call from Lead Table." It gives two options for starting the call from a contact row: use `zp-make-call`, or launch through a URI scheme. Either way, the scenario adds a second step, which is to subscribe to call status events and use them for UI updates. The call launch and the event subscription together make up the pattern: one starts the call from the row, and the other keeps the interface current as the call's status changes.